A dog-walking marketplace shows a blank chat bubble after a walker asks what to wear, and the developer suspects a failed call. The response is valid: it is the first half of a tool loop in the Claude Messages API, in which Claude asks the app to run a function. In Anthropic's example, `claude-opus-5-6` thinks, calls the tool and stops. The `content` array holds a `thinking` block and after it a `tool_use` block, with no text to display yet.

```json
{
  "role": "assistant",
  "content": [
    { "type": "thinking", "thinking": "", "signature": "EosnCkYICxIMMb3L" },
    {
      "type": "tool_use",
      "id": "toolu_01T1x1fJ34qAmk2tNTrN7Up6",
      "name": "get_weather",
      "input": { "city": "San Francisco" }
    }
  ],
  "stop_reason": "tool_use"
}
```

The excerpt's `stop_reason` of `tool_use` tells the app to run `get_weather` and send another request with the result before rendering anything in the bubble.